On election night, a newsroom fact-sheet tool gets refusals when it charges its largest publisher's Claude organization. The tool's owners would rather absorb the cost than leave reporters waiting.

Claude Platform OAuth linked billing (beta) allows this. Send the refused request again as one that you pay for, with `bill_to: "self"` in `billing_policy`. A request that sends `billing_policy` needs the beta header `user-profiles-billing-2026-10-01`.

The credential matters. The resent request must authenticate as your app's operator service account, not with the customer's access token, so code that normally attaches the publisher's token has to switch credentials for this fallback.

The fallback isn't open to everyone. An organization that Anthropic has limited to billing customers can't pay for requests itself, so the owners should know whether that limit applies to them before they rely on it.